**Local transcript cleanup when a session store is in use**

An agent built with the Claude Agent SDK for Python and a `SessionStore` backend, such as the reference Redis adapter, has two places to consider for transcript retention: the backend and the local disk. The local-disk transcripts live under `CLAUDE_CONFIG_DIR`, and they are cleaned up on their own schedule, apart from whatever expiry you set up in the backend. What governs that local sweep is the CLI's `cleanupPeriodDays` setting.